**Migration note: replacing the stubbed calendar result in a Claude tool script**

*Current state.* Our Python prototype follows the single-call example in Anthropic's "Build a tool-using agent" tutorial, running on `claude-opus-5-6`. When Claude calls the `create_calendar_event` tool, the script answers with a fixed dictionary:

```python
result = {"event_id": "evt_123", "status": "created"}
```

The value is hardcoded only to keep the example self-contained. It is enough for Claude to write a confirmation such as "I've scheduled your 30-minute sync with Alice and Bob for Monday, March 30 at 10am.", yet no event is created anywhere. A real system calls its calendar API on this line.

*What the real call has to accept.* The tool's `input_schema` is a JSON Schema of `"type": "object"` with the properties `title`, `start`, `end`, `attendees` and `recurrence`. Its `required` list is `["title", "start", "end"]`, so the calendar code has to cope with inputs that lack the other two.

*Handling repeats.* When `recurrence` is supplied, it is an object and not a string:

```python
"recurrence": {
    "type": "object",
    "properties": {
        "frequency": {"enum": ["daily", "weekly", "monthly"]},
        "count": {"type": "integer", "minimum": 1},
    },
}
```

The calendar adapter therefore needs a mapping for three frequencies and for a whole-number count starting at 1.

*What stays the same.* Whatever the calendar returns still goes to Claude in a `tool_result` block inside a message with the `user` role. Claude's earlier response, which holds the `tool_use` block (its request to run the tool), still precedes that message under the `assistant` role, giving Claude the complete history of the exchange.